A local Model Context Protocol (MCP) server is ordinary software that a user installs and runs on a laptop or workstation. For IT, security and platform administrators, this means the protocol offers no fleet control: MCP cannot inventory, patch or contain processes on machines that it does not manage. Those jobs stay with the organization's endpoint and software governance, a responsibility that administrators already hold. Local MCP servers add a new package type to that work.